**A caterer weighing an upgrade**

Dev runs a two-person catering business on Claude's Free plan. He wants a spreadsheet for costing menus, a board where he and his partner can rearrange ideas for the spring season, and a visual overview of bookings by month.

Three kinds of Claude artifact match those needs, an artifact being work Claude builds beside a chat with its own shareable page. Claude Sheets (in beta) makes spreadsheets, Claude Whiteboards (in beta) makes shared boards, and Claude Data makes dashboards. All three come with the paid plans: Pro, Max, Ultra, Team and Enterprise. Free does not include them.

On a paid plan, Dev asks in the conversation, for example "Start a whiteboard to plan our spring menu." On Team and Enterprise, an owner of the organization decides which kinds members can use.